**Q: My first Claude Agent SDK agent works, which is exciting! Now I want it to remember earlier turns, talk to our database, and run my own code around its tool calls. Which features should I learn?**

Each need maps to one feature, and a fourth covers approval:

* **Sessions** let you build multi-turn agents that maintain context, which handles remembering earlier turns.
* **MCP servers** connect the agent to databases, browsers, APIs and other external systems. `mcpServers` is among the fields on the TypeScript options object.
* **Hooks** run custom code before or after tool calls.
* **Permissions** control what the agent can do and when it needs approval.

For your project, that means sessions for context, an MCP server for the database, and hooks for your own code.